Eight credits per second is the QuickDesign rate for a Topaz upscale at 4K, four times the 2 credits per second charged at 1080p and eight times the single credit per second charged at 720p. At those rates, a 24-second video comes to 192 credits at 4K and 48 credits at 1080p. These per-second, per-resolution prices belong to the model `topaz-video-upscale`, as documented by the QuickDesign skill in the claude-plugins-community repository.